Visitors chat with a museum guide app for a whole afternoon, and the backend condenses their conversations. Its error handler reads a code from every failed call, and it breaks when the code is missing.

With on-demand compaction (Claude API beta, header `compact-2026-09-04`), both the request for a summary and any later request carrying the resulting `compaction` block can fail outright. Most 400 errors explain in their message what to remove or resend. Only some add an `error.details.error_code` beginning with `compaction_`. Parameter errors, such as sending a field that can't be combined with `compaction`, have the message alone, so the handler must treat the code as optional and log the message.

One case simply needs a retry: a 529 `overloaded_error` whose `error.details.error_code` is `compaction_unavailable`. It signals a transient server problem while producing a block, or while reading one that the app sent back.